Ingrid, a QA lead, keeps acting as the middle step for her team's agent. She reads its output, notes the missed requirements, pastes them back in, and waits for another attempt. She also distrusts having the agent mark its own work in the same conversation.

Giving a Claude Managed Agents session a rubric, a list of criteria defining done, automates her role in that cycle. A separate grader, running in its own context window, evaluates the output against the criteria. Claude reads the grader's feedback, goes back in, fixes what it missed and resubmits, iterating until the criteria are met. In Anthropic's website optimization demo, where the rubric asked for a Lighthouse score above 90, this loop took the score up to 96. Ingrid's job becomes writing the criteria.